**`navigate` and the domain allowlist in the browser use tool**

`navigate` is the member of Claude's browser use tool (`browser_toolset_20260801`) that loads URLs, and the application's handler for it is one of two places where host restrictions belong. A deployment should limit the hosts that the browser can reach to a domain allowlist. That list is enforced at the network layer, then checked again in the `navigate` handler after redirects. Loopback, link-local and private address ranges should be blocked as well, unless the task needs them.